Smart reports, which show how an organization uses Claude, are offered on Claude Enterprise plans, with several exclusions. They aren't available to organizations that use customer-managed encryption keys (CMEK), a HIPAA configuration, or a hybrid deployment. A further exclusion applies to Claude Code: for Claude Enterprise organizations that use zero data retention, smart reports are unavailable for Claude Code.